**Starting a Claude Tag gateway from Python sample code**

To build a gateway that verifies Claude Tag identity tokens without starting from nothing, you can begin with Anthropic's Apache 2.0 Python sample. It needs TLS terminated ahead of it, as it serves only plain HTTP. Two edits to `config.yaml` prepare it: point `audience` at the public address you register, such as `https://gateway.example.com`, and list the **Control subject** (the test identity reserved for the console's connection check) under `principals` with `allowed_services: []`. The repository is github.com/anthropics/claude-tag-wif-gateway-sample.